Shared runners are a poor home for a long-lived Anthropic organization admin credential. When the Anthropic Terraform provider runs there against the Claude API, it is not the only code with access to the environment. Provisioners can read credentials from it, external data sources can too, and so can any other provider in the same configuration. Don't keep such a credential on a runner that is shared.